**Proving that tests can fail**

To show that its tests are capable of failing, the Code Modernization plugin breaks one line of the new code on purpose. The requirement is that tests then fail because of that single change, and their failure is the proof being sought. In the plugin's glossary, this intentional one-line fault is named a canary.